Nadia runs a small catering business and has a meeting with a wedding venue in two days. She needs slides that explain her menus and pricing, and she wants them to look like her company's other material, but she has no time to lay them out by hand.

The Beautiful.ai plugin, listed in the Claude marketplace on claude.com, addresses this job. Its listing says the plugin builds and edits presentations with the user, in the chat. The instruction it gives is short: "Describe what you need and get a designed deck in your workspace, on your Brand Kit." Nadia would write in the conversation what the presentation should cover. According to the listing, the result is a designed deck, meaning a set of slides, that lands in her workspace and uses her Brand Kit.